before-you-build is one of the three skills in the KitScout plugin on the Claude Marketplace. Its description says to use it before writing code, when the user asks to build or automate something new. The kinds of project it names are an app, program, bot, script, pipeline or integration. Example requests in the description include "make a program that..." and "how do I automate...".